**I'm the primary owner, trying to link our Console org to our Claude Enterprise org for Compliance API testing, but I see no merge option in claude.ai. Why is it missing?**

The **Merge organizations** section, on the Organization and access page under **Organization settings**, is conditional. Two things must both be true for it to appear: your organization has a parent organization, and it has a verified domain. If the domain is the gap, complete the **Verify your domain(s)** step that is part of setting up single sign-on (SSO).

Either of two other conditions hides the section. One is that your organization is a hybrid deployment. The other is that your parent organization is enrolled in Centralized Management. Check all four points against your setup.